**How the inventory-planner skill has Claude draft purchase orders and vendor emails**

Once a buy list exists, the inventory-planner skill in Anthropic's small-business plugin gives Claude the following instructions for purchase orders (POs) and supplier emails.

1. **State the order before asking.** Claude names the vendor, the line items and the total, and only then asks for approval.
2. **Draft the email in the owner's voice.** The plugin's shared voice profile is the guide. If no profile exists yet, Claude asks for three emails the owner has already sent a supplier. An owner who would rather not share them gets a plain, neutral email, with a statement that it is not in their voice. Inventing a personality for someone's vendor relationship is ruled out.
3. **Wait for an explicit yes.** A PO commits money, and a vendor email goes out under the owner's name and spends goodwill, so neither is sent without approval.
4. **Offer a recurring calendar block.** This applies when Google Calendar is connected. The skill holds that the restock decision works "far better as a rhythm than as a fire drill."
5. **Keep the approved PO document.** The inventory-planner skill owns it.
6. **Hand off a coded memo.** With QuickBooks or NetSuite connected, Claude passes another skill, `ap-processor`, a memo for each PO listing the vendor, PO number, total, expected date, and the account, class and job. The bill can then three-way-match against a real record when it arrives. The `ap-processor` skill reads POs and does not create them.